**Getting an absolute path into the Claude for Desktop config**

Windows Command Prompt's `cd` command and the `pwd` command on macOS and Linux both show the absolute location of a server's folder. Claude for Desktop requires that full form, not a relative one, when it is pointed at a Model Context Protocol (MCP) server. A Windows path has to be adjusted before it goes into JSON, either by doubling each backslash, as in `C:\\ABSOLUTE\\PATH\\TO\\PARENT\\FOLDER\\weather`, or by switching to forward slashes. The finished value goes into the server's entry in `claude_desktop_config.json`.